The job-post-builder skill's worked example, in Anthropic's Small Business plugin, scores candidates on a rubric with anchors at 1, 3 and 5, written specifically for the role rather than generic ones. For the example's payments PM role, a 5 on "Ownership" means the candidate proactively identified a checkout failure mode no one asked them to track, drove the fix and documented it for the team. The accompanying debrief guide has interviewers share scores before discussion and focus the debrief on divergent scores.